One misspelled bird name slipped into a zoo's keeper-briefing add-on for Claude. The developer looks for a way to edit the stored build in place and finds none.

Claude Enterprise plugin versions are immutable. Every upload creates a new version, whether it comes from the Plugins API, from claude.ai or from a Git synchronization. For an organization-owned plugin in a `manual` (upload-based) marketplace, the fix is another upload: `POST /v1/organizations/plugins/{plugin_id}/versions`, with an Enterprise Admin API key that has `write:plugins`.

Two pointers on the plugin show the outcome. `latest_version_id` names the newest version, and `served_version_id` names the one members are served. `served_version_pinned` is `false` by default, and then the served version normally follows the newest. This excerpt shows a pinned plugin whose newer version is stored but not served:

```json
{
  "served_version_id": "pluginver_01Km7tL4pR9xF5sU2zV3jP6q",
  "served_version_pinned": true,
  "latest_version_id": "pluginver_01Jd5sK2nQ8wE4rT6yU1iO3p"
}
```